In a Claude Messages API request with async tools, `` `tool_result` blocks must come before other content `` reports a late result that has something else in front of it. A late result is a further `tool_result` for a call that was first answered with `status: "running"`. The content in front can be text, an image or another kind of content. It can sit in the late result's own `user` message or in the `user` message immediately before, because the API merges consecutive `user` messages.